QuickBooks in Claude is a plugin that lets a business owner hand bookkeeping requests to Claude. The owner can ask Claude to categorize transactions, reconcile accounts, manage bills, and draft reminders for invoices that are overdue. Changes are not saved automatically: the owner reviews and approves them first.